Four hundred hiking-trail descriptions need translating into German for a national park app, and the developer has been sending them to Claude one at a time from a laptop. Nobody needs the translations immediately, so the Message Batches API fits: it accepts many Messages requests together and processes them asynchronously.

Each trail becomes one entry with two parts. The `custom_id` identifies that Messages request and must be unique. The `params` object holds the standard Messages API parameters. The whole list is passed in the `requests` parameter of the create call. In the Python SDK:

```python
import anthropic
from anthropic.types.message_create_params import MessageCreateParamsNonStreaming
from anthropic.types.messages.batch_create_params import Request

client = anthropic.Anthropic()
trails = {"trail-001": "A steep climb to the lake.", "trail-002": "A flat forest loop."}

message_batch = client.messages.batches.create(
    requests=[
        Request(
            custom_id=trail_id,
            params=MessageCreateParamsNonStreaming(
                model="claude-opus-5-6",
                max_tokens=1024,
                messages=[{"role": "user", "content": f"Translate into German: {text}"}],
            ),
        )
        for trail_id, text in trails.items()
    ]
)
```